The operations team at a hotel chain is moving its guest-services agents from self-hosted Claude Managed Agents 0.18.0 to 0.20.0. It wants two weeks of observation before committing, with a cheap way back if something misbehaves.

One default works against that plan. Release 0.20.0 turned dynamic workflows on by default. Once the first workflow run has happened, the only way to roll back is to restore a database backup, and that discards everything written since the backup was taken.

To keep the option open, the team sets `workflows.enabled` to `false` and leaves it that way until it is sure it will stay on 0.20.0. The edit belongs in the new release's files only, made before the maintenance window, because the old release doesn't start with a setting it doesn't support.